# Monthly API credits on Claude subscription plans

A Claude subscription at the Max, Ultra, or Team level comes with a monthly allowance of credits for the Claude Platform, the developer side of Claude. The purpose of these credits is to let subscribers build Claude into their own apps and agents through the Claude API. Discounted Team plans, namely Nonprofit and Scientists, are included. Free, Pro, and Enterprise plans do not receive the credits.

The amount depends on the plan:

| Plan | Credit each month |
| --- | --- |
| Max | $100 |
| Ultra | $200 |
| Team, Standard seat | $20 per seat |
| Team, Premium seat | $100 per seat |

Discounted Team plans use the same per-seat amounts, in USD. A Team plan does not give each member a separate allowance. The per-seat amounts are added into one monthly balance, which cannot exceed $500. The sum is based on the seats on the plan at the time the credits are granted, so three Standard seats and two Premium seats produce $260 a month.

Credits have to be claimed, and the claim works by linking a Claude Console organization to the plan. From then on, that organization receives the credits each month. A subscriber who has no Console organization can create one while claiming, or at platform.claude.com.

The allowance is separate from the usage limits of the subscription itself. Claiming it leaves the limits in Claude, Claude Code, and Claude Cowork exactly as they were. A Max subscriber who links an organization gains $100 a month for building on the Claude Platform and keeps the same limits when chatting in Claude.